**Q: Fixed a bug in the Claude Code Base Action. I open the PR on the base-action mirror repo, right?**

No, send it to anthropics/claude-code-action. The mirror of the `base-action` directory carries a disclaimer, `MIRROR_DISCLAIMER.md`, that says in bold: "Do not submit PRs or issues to this repository." It directs contributors to the main repository for three things:

- Pull requests go to https://github.com/anthropics/claude-code-action/pulls
- Issues are reported at https://github.com/anthropics/claude-code-action/issues
- Documentation is at https://github.com/anthropics/claude-code-action#readme

The same rule covers bug reports. If you would rather describe the problem in the Claude Code Base Action than patch it, file the issue on anthropics/claude-code-action and leave the mirror's tracker alone.